**Q: In the anthropics/commerce-agents ticketing example, the remaining count is just capacity minus tickets sold, correct?**

Not quite. `remaining()` on `TicketingEngine`, defined in `api/ticketing.py` of the entertainment example, subtracts three things from capacity: sold tickets, held tickets and offered tickets. A ticket that someone is holding, or one offered to the waitlist, does not count as available. Holds are temporary and expire after `HOLD_TTL_S`. Returned tickets turn into waitlist offers, and transfers stay cancellable. Both the storefront backend and the merchant backend share this one engine, so they work from the same counts. The engine never takes payment: it charges nothing.